**`app.getHostContext()`, `app.onhostcontextchanged` and `app.requestDisplayMode`**

`app.getHostContext()` and `app.onhostcontextchanged` carry information from the host to an MCP app widget running in a chat iframe. The `build-mcp-app` skill (`mcp-server-dev` plugin) lists what they provide: the theme, host CSS variables, `containerDimensions`, `displayMode` and `deviceCapabilities`. A related member of the same ext-apps `App` class runs the other way. With `app.requestDisplayMode({mode})`, the widget asks the host for one of three modes, `inline`, `pip` or `fullscreen`.

```js
app.getHostContext()
app.requestDisplayMode({mode})
```